A medical writer has to sketch a three-arm device study on one page and is unsure what kind of drawing to start from. The NIH/FDA clinical trial protocol template, bundled with the clinical-trial-protocol skill in Anthropic's `anthropics/healthcare` repository, offers three example formats for Section 1.2, Schema, which is the overview diagram of the study: a flow diagram, a process diagram and a timeline diagram. Each is illustrated for a randomized controlled trial.

One example may suit a study better than another, depending on its nature. None is meant to be copied unchanged: the examples show the level of detail needed and must be customized for the protocol. The template suggests revisions such as changing the method of assignment to study group or adding study arms or visits. The writer picks the closest format, revises it with study-specific information and adapts it to show all three arms.